**Q: How is the size of a fallback credit worked out? The two models I use might not count my prompt the same way.**

The count that matters is the fallback model's, meaning the model that serves your retry after a refusal. Fallback credit (a Claude Platform beta, header `fallback-credit-2026-07-01`) measures the amount on the prompt as that model counts its tokens. There is also a ceiling: the amount never exceeds what the refused request read from its cache. So a refused request that read 100,000 cached tokens can't produce a credit above 100,000 tokens. For valuation, the credit prices the cache at the 5-minute cache write price.